**Nothing to read does not mean safe to omit**

A serializer that skips any content with blank text will also skip thinking blocks that Claude Mythos 5.2 returned without text. The assistant turn it sends back then differs from what the Claude API produced. Code that rebuilds a saved conversation is another source of trouble, with its own remedy. On models with preserved thinking, both are causes of prefix check failures, so each assistant turn should go back whole, with empty-text thinking blocks included.